When a Claude Code slash command needs two separate values from the user, such as a deployment target and a version, positional placeholders carry them into the prompt. The first value is written `$1` and the second `$2`, while frontmatter records what each one means through `argument-hint`.

```markdown
---
description: Deploy to environment
argument-hint: [environment] [version]
---

Deploy to $1 environment using version $2
```

The README of the plugin-dev command-development skill, in anthropics/claude-plugins-official, titles this example Command with Arguments.